**Messages between projects in Claude Code**

Messages between projects let Claude in one Claude Code project message Claude in another of your projects, to pass on a decision, ask a question, or hand over work. They are available on Pro, Max, and Ultra plans. On Team and Enterprise plans, an Owner first needs to turn on the **Messages between projects** setting at **Organization settings > Projects** (claude.ai/admin-settings/projects). A project, in public beta, is one ongoing conversation where Claude coordinates related work.